`providerChainResolver`, an option of the `AnthropicBedrock` constructor in the Anthropic SDK for AWS Bedrock (TypeScript and JavaScript), takes an async function. That function returns a credential provider, which is itself a function, rather than the credentials. The option serves non-Node environments that lack the default AWS credential provider chain. Beside it, `awsRegion` sets the AWS region.

```js
import { AnthropicBedrock } from '@anthropic-ai/bedrock-sdk';

const customCredentialProvider = async () => {
  return {
    accessKeyId: 'your-aws-access-key-id',
    secretAccessKey: 'your-aws-secret-access-key',
  };
};

const client = new AnthropicBedrock({
  awsRegion: 'us-east-1',
  providerChainResolver: async () => {
    return customCredentialProvider;
  },
});
```